A developer of an outdoor-event scheduler has asked Claude to keep its weather lookups true to a schema, and the request succeeds. She now searches the response for a separate "validated arguments" field and can't work out which part to hand to her function.

With strict tool use on the Claude API (`strict: true` on a tool definition), the validated arguments are in the tool use blocks of the response content, at `response.content[x].input`, where `x` is the block's position. A call to a `get_weather` tool looks like this:

```json
{
  "type": "tool_use",
  "name": "get_weather",
  "input": {
    "location": "San Francisco, CA"
  }
}
```

Her code picks the block whose `type` is `tool_use`, reads `name` to choose the function, and passes `input` to it. That `input` follows the tool's `input_schema` when the stop reason is `tool_use`.